**The beta namespace in the Managed Agents SDKs**

`client.beta.*` is where every Claude Managed Agents resource lives in the Python and TypeScript SDKs, and those two languages share identical method names. The Go SDK exposes the resources under `client.Beta.*` and renames two common verbs: `create` is `New`, and `retrieve` is `Get`.

```
Python / TypeScript             Go
client.beta.agents.create       client.Beta.Agents.New
client.beta.agents.retrieve     client.Beta.Agents.Get
```